`POST /transcribe` is the route exposed by the Zoom plugin's Fast Mode Node Example. It accepts an upload through `upload.single('file')`, with `multer` configured for memory storage. If a file arrives, the route forwards it to Zoom Scribe as multipart `FormData` with two fields: `file`, a Blob made from the buffer and given the original filename, and `config`, the transcription settings as a JSON string.

```js
if (req.file) {
  const form = new FormData();
  form.append('file', new Blob([new Uint8Array(req.file.buffer)]), req.file.originalname);
  form.append('config', JSON.stringify(config));
```